Issuing an RS.GE e-waybill or e-invoice, and then tracking it, is something a company in Georgia can do by asking Claude in plain language. Both actions, issuing and tracking, apply to both document types. Claude gains this ability through Waybill.ge, a Claude marketplace plugin that links Claude with the financial systems a Georgian company uses.